The m5-onboard skill (cwc-makers plugin) tells Claude not to run `onboard.py` as a foreground command in Claude Code's Bash tool. That tool does not stream output back until the command exits, so the 2–3 minute run looks like a hang before the button prompt ever reaches the user. The skill says to launch with `run_in_background: true`, `tee` the output to a log file, and watch it with the Monitor tool or periodic `tail` via Read:

```
python3 scripts/onboard.py --apps buddy 2>&1 | tee /tmp/m5-onboard.log
```

Adding `2>&1` alone is not the fix, because the issue is streaming rather than redirection.